"Even I can't change the model?" asks the owner of a veterinary-clinic chain's Claude organization, after claude.ai rejects her edit. Her developer recently had Claude Tag read-only mode turned on so that Terraform controls Claude's Slack settings.

The refusal is by design, and it applies to organization owners too. With some exceptions, the mode makes claude.ai and Slack refuse these changes by a person:

- Switching Claude on or off
- Editing other setting values, such as the model and instructions
- Attaching or detaching Claude Tag Bundles, which give Claude access to things such as repositories
- Setting up or removing a channel in claude.ai's administrative settings
- Disconnecting a Slack workspace in claude.ai

One exception is that people can still edit a Bundle's contents. The Claude Tag API that Terraform calls is in beta, for Claude Enterprise organizations only.